**Testing a Klaviyo campaign, flow, or form**

A clear hypothesis and a decision rule are the two elements that one Claude plugin skill brings to tests in Klaviyo. The skill covers both the design of a test and its interpretation, whether the thing under test is a form, a flow, or a campaign. The marketplace listing for the Klaviyo Skills – Automations.app plugin describes it this way and names it `klaviyo-ab-testing`.